**If our server disconnects a customer programmatically, does Anthropic send them anything? And can they find out from an email which colleague unlinked us?**

Yes to the first, no to the second. With Linked billing (beta, on Claude Platform), ending a connection from your back end through the API is one of only two endings that trigger an email to the customer. The other is the customer unlinking your app themselves, and that email leaves out the name of the person who did it.

In both cases the recipients are the customer's members with the Admin or Billing role. Every other way that a connection can end sends nothing. Delivery isn't guaranteed either, so when your app unlinks a customer, tell them yourself.